Metadata, known as Level 1, is the one part of an Agent Skill that Claude always loads. It is the discovery information in the Skill's YAML frontmatter, which Claude reads at startup and places in the system prompt. Before a Skill is triggered, nothing of it sits in context except the name and the description. Because that footprint is so light, a developer can install many Skills, Claude's packages of instructions and resources, with no context penalty.